Halfway through a deal, an analyst stares at a folder of seller documents and wonders which requested files are still missing. She could simply type "what do we still need", because that phrase is one of the triggers of the `dd-checklist` skill in the private-equity plugin of Anthropic's anthropics/financial-services repository.

The skill's description names three occasions for using it: kicking off diligence, organizing a data room review (the data room being the collection of documents the seller makes available) and tracking outstanding items. It lists five trigger phrases:

- "dd checklist"
- "due diligence tracker"
- "diligence request list"
- "what do we still need"
- "data room review"

The analyst's question falls under tracking outstanding items, while a colleague starting a new deal might write "diligence request list" instead.